Speech therapists use a HIPAA-governed app in which Claude assigns home exercises through a function call. The developer needs each call to identify the child and has to decide where the name goes.

Strict tool use (`strict: true`, Messages API) is HIPAA eligible, and protected health information (PHI) has one permitted home: message content, meaning prompts and responses, where HIPAA safeguards protect it. PHI must never appear in a tool schema definition. The schema therefore declares a generic field, as in this Python SDK tool definition:

```python
{
    "name": "assign_exercise",
    "strict": True,
    "input_schema": {
        "type": "object",
        "properties": {
            "patient_name": {"type": "string"},
            "exercise": {"type": "string"},
        },
        "required": ["patient_name", "exercise"],
        "additionalProperties": False,
    },
}
```

The therapist's message supplies the actual name, and the value comes back in Claude's response.